**Briefing: cost reporting in the Claude Enterprise Analytics API**

On May 7, 2026, Anthropic announced that the Claude Enterprise Analytics API now reports token usage and cost in US dollars. The capability arrived as four new endpoints, released in public beta for admins of Claude Enterprise organizations on consumption plans.

**What was added.** The four endpoints are `user_usage_report`, `user_cost_report`, `usage_report` and `cost_report`. All four carried the public beta label at the time of the announcement.

**Why Anthropic says it matters.** Anthropic describes the endpoints as a way to track spend "beyond dashboards, CSV exports, and the monthly bill." It names three places where an organization can send the data:

- chargeback, the practice of assigning costs to the internal groups that incurred them
- the organization's own business intelligence (BI) tools
- invoice reconciliation, the checking of a bill against an organization's records

**Who is covered.** The beta is for Claude Enterprise organizations on consumption plans. A limit applies to seat-based plans: for those, the cost data only covers extra usage. A finance team at an organization on a seat-based plan should therefore read any USD figure from these endpoints as the cost of extra usage alone.